# Worked example: matching one team's tools to the productivity plugin

Suppose a team chats in Discord, keeps its documentation in Guru and tracks work in Linear. It wants to use the productivity plugin from Anthropic's `anthropics/knowledge-work-plugins` repository, which installs with:

```
claude plugin marketplace add anthropics/knowledge-work-plugins
claude plugin install productivity@knowledge-work-plugins
```

The plugin's files refer to tools with placeholders of the form `~~category`, each meaning whichever tool the user has connected for that category. The exercise is to see what each placeholder would mean for this team.

**Linear.** The placeholder is `~~project tracker`, which can stand for Asana, Linear, Jira or any other project tracker with an MCP server (the server that connects a tool). Linear is one of the included servers, alongside Asana, Atlassian (Jira/Confluence), monday.com and ClickUp. Had the team used Shortcut, Basecamp or Wrike, it would have found its tracker among the other options instead.

**Discord.** Chat is `~~chat`, and the server that the plugin includes for it is Slack. Discord is one of two other options named in the plugin's CONNECTORS.md, the second being Microsoft Teams.

**Guru.** For `~~knowledge base`, Notion is the included server. Guru appears among the other options, together with Confluence and Coda.

One of the team's three tools is therefore included and two are alternatives. The alternatives still fit, because the plugin's `.mcp.json` pre-configures specific MCP servers while any MCP server in the same category works. With MCP servers for Discord and Guru connected, `~~chat` means Discord and `~~knowledge base` means Guru.